# Annotated pseudocode: the `stop_reason` loop on the Claude API

The sketch below is language-neutral. Every function in it is a placeholder for application code, not an SDK call.

```
messages = [user_message]
response = send(tools, messages)                  # A

while response.stop_reason == "tool_use":         # B
    results = []
    for call in tool_use_blocks(response):        # C
        output = run_tool(call)                   # D
        results.add(make_tool_result(call, output))
    messages.add(response)
    messages.add(user_message_with(results))
    response = send(tools, messages)

handle_stop(response.stop_reason)                 # E
```

**A.** The opening request contains the `tools` array and the user message.

**B.** `"tool_use"` is Claude's signal that it wants client tools, the ones the application executes, to be run. The loop repeats for as long as that value comes back.

**C.** An inner loop is needed because one response may hold several `tool_use` blocks. Each requested tool gets run, and each output is formatted as a `tool_result` block.

**D.** This line waits for the tool. For a slow user-defined tool, async tools are an optional alternative: the application replies with a `tool_result` block while the tool is still working and delivers the output later. Choosing them requires changing this loop.

**E.** Control reaches this line on any other value, for example `"end_turn"`, `"max_tokens"`, `"stop_sequence"` or `"refusal"`.

**What the sketch does not run.** Server tools such as `web_search` have no execution step here. In a turn that calls only server tools, Anthropic's server-side loop executes them and hands their output to the model before the response is returned, so the application ordinarily reads the final answer directly. The exception is a server-side loop that stops before completing, most often because it pauses.